`BetaWebhookVaultCreatedEventData`, `BetaWebhookVaultArchivedEventData` and `BetaWebhookVaultDeletedEventData` are the three vault event data types in the Claude API's beta webhooks. Their `type` values are `vault.created`, `vault.archived` and `vault.deleted` respectively. Every one has `vault_id`, the ID of the vault that triggered the event, along with `organization_id`, `workspace_id` and `id`. The `id` field is deprecated in favor of `vault_id`. The created type looks like this:

```text
type: "vault.created"
organization_id: string
vault_id: string
workspace_id: string
id: string
```